**Q: My understanding is that the Code Review plugin in the Claude marketplace is basically one bug-finding agent. Is that right?**

No. Bug detection is only one of five jobs. The Code Review plugin uses five independent reviewer agents, and each analyzes the pull request's changes from a different angle:

1. Checking compliance with CLAUDE.md
2. Detecting bugs
3. Analyzing context from the git history
4. Reviewing comments on previous pull requests
5. Verifying code comments

So a single review looks at the git history and earlier PR comments as well as the changed code itself. The five reviewers work in parallel.